Manoj Watanabe owns the tooling budget for a games studio on an Enterprise plan. The studio has crunch weeks before each release, and he keeps a hand-made spreadsheet of who says they used Claude Code on which day, hoping to work out how many seats the busy stretches need.

Claude Code usage analytics already tracks this. Its activity trends metric is a daily view of active users and sessions over time, and following it shows when a team uses Claude Code most effectively and helps make sure seat allocation is adequate at peak periods. As an Owner with the required seat (Chat + Claude Code on usage-based Enterprise plans, Premium on seat-based ones), Manoj goes to Analytics > Claude Code and selects the Usage tab, whose data refreshes daily.